Slides are due for a local meetup, where a developer will show off her wedding-toast writer. Its agent redrafts each toast until a separate check approves the length and tone. The organizer asks every speaker for a closing slide on where the demonstrated technology cannot be used.

Her redrafting loop is the outcomes feature of Claude Managed Agents, in beta under the header `managed-agents-2026-04-01`. An outcome states the desired result, and a grader scores the work against a rubric. One line for the slide is definite: the HIPAA status of outcomes is "Not eligible". A workload that requires HIPAA eligibility therefore cannot be built on them.

She should word the line broadly. The status applies to all Managed Agents sub-features, so dropping the outcome and using another part of Managed Agents does not produce HIPAA eligibility.